**Q: One of my MCP servers shows `pending` in the init message from the Claude Agent SDK. I assume that means it missed its chance and is unavailable for this session?**

That assumption is wrong: `pending` only means the server was still connecting when the first turn started. In the Claude Agent SDK, Model Context Protocol (MCP) servers start connecting when the session starts. The first turn waits for some of them so that Claude can use their tools right away, but it doesn't wait for all of them, and the wait varies with the kind of server and where you configured it. A server that hasn't finished by then appears as `pending` in the init message, which reports each server's status at that moment. It keeps connecting in the background, and Claude can use its tools once it connects.